One organization in Claude for government may have spare seats while another on the same billing account needs them. When the pool is fully allocated, the tenant administrator saves the lower number for the first organization before saving the higher number for the second, since combined allocations can't exceed the pool. Both edits are made on the tenant admin portal's Seats page.